cosign, Helm, cluster nodes, and Docker generate the outbound traffic around an install or upgrade of the Claude Enterprise MCP tunnel stack. cosign acts first: its verification step contacts `us-docker.pkg.dev` and `tuf-repo-cdn.sigstore.dev`. Helm, the cluster nodes, and Docker then connect during the install or upgrade itself, either to `us-docker.pkg.dev` or to your own registry mirror. Both kinds of traffic use 443 TCP.